Diego, a contractor fixing a billing application written in C#, wants to change one method. He first has to see where it is defined and every place that calls it, and the client expects his edits to follow the formatting rules in the repository's .editorconfig file.

Claude Code with the C# LSP plugin has features that match this job. Go-to-definition leads to where the method is declared, and find references locates its uses. Code formatting comes with .editorconfig support, which matters for the client's style file. The plugin's key features also include automatic error detection and reporting, so problems are flagged without his asking, and smart suggestions based on project context. Diego gets these by installing the plugin and the csharp-ls language server, which requires .NET SDK 6.0 or later.